The **Support** link in the footer of the Claude for Government admin portal is one of two ways for administrators to report a problem. The other is contacting the agency's Anthropic representative. The admin portal opens in a browser at the agency's Claude for Government address followed by `/gateway`, not inside the Claude Desktop app.